### Structured outputs and scripted tool calls in one tool definition

*We adopted strict mode across our Claude API tools last quarter. Now I'd like Claude to loop over our inventory lookup from a script. Both features are about tools, so surely they stack?*

They don't combine on the same tool. Programmatic tool calling is the feature in which Claude writes code that runs in the code execution container and calls your tools from there; it needs the code execution tool at version `code_execution_20260120` or later. A tool that carries `strict: true`, the strict mode from structured outputs, is unsupported for that kind of call. For your inventory lookup this means picking one: define it without `strict: true` if Claude's code should call it, or keep strict mode and accept that the script can't use it.